**Which Claude plugin tools cover Brightflag invoices**

For invoices held in an Enterprise Legal Management platform, one Claude marketplace plugin supplies a set of four tools. A single one is a search tool, `search_invoices`. The remaining three are `get_invoice`, `get_invoice_review` and `get_invoice_workflow`, named for the invoice itself, its review and its workflow. All four belong to the Brightflag plugin, which connects Claude to the Brightflag platform for corporate legal teams and outside counsel.